A person who remembers the subject of a note but has forgotten its wording can look for it by meaning, using semantic search. A person who knows the notebook, tag or date can filter on those with Evernote's search grammar, which is the keyword approach. Both routes are described in the Claude marketplace listing for the Evernote plugin, as features of the Evernote MCP server that links an Evernote account to AI tools.